The product manager of a podcast-editing suite assumes that Anthropic's yes to a client's application changes how that client's requests are handled automatically, and schedules no engineering work. The client is an end customer, a studio that applied directly to Anthropic for zero data retention (ZDR) on Covered Models. Approval alone moves nothing.

On this path the vendor runs two Claude API workspaces: one with ZDR for approved end customers, and one with 30-day retention for all others. When the studio's user profile, retrieved by ID, shows `active` at `programs.efs.features.data_retention_exemption.status`, the vendor starts sending the studio's requests through the ZDR workspace. ZDR applies only after that move, and the vendor should tell the studio so. If the studio serves Claude to customers of its own, those requests stay in the 30-day workspace.